Parallel reasoning across separate context windows is how organizations are expected to get the largest performance gains from coding agents once multi-agent systems take over from single-agent workflows. In this forecast, several agents working together in 2026 handle work whose complexity would have been hard to imagine one year before. The prediction comes from Anthropic, which lists it as Trend 2, "Single agents evolve into coordinated teams," in its 2026 Agentic Coding Trends Report.